Yesterday Farah launched a background Claude Code task from her shell while troubleshooting her setup. Today she notices it isn't using any of her customizations, and she can't recall why.

Agent view (`claude agents`, in research preview) has the explanation. Selecting the row and pressing `Space` opens the peek panel, a preview of the session, which shows this line:

```text
safe mode · customizations are off
```

It means the session was started from the shell with `claude --bg --safe-mode` and runs with her customizations turned off. Leaving it that way is fine. To continue the same conversation with customizations back on, she runs two commands in order, both in her shell, with the session's ID in the first:

```bash
claude stop <id>
claude --resume
```